**What can I do ahead of the window, and can I clean up the old release?**

*Question:* I'm upgrading self-hosted Claude Managed Agents to 0.20.0 next week. I was going to unpack the new release during the downtime, move my config into it, and delete the old files to free up disk. Good plan?

**Answer:** Change both parts. Extract the new release before the maintenance window begins, so the preparation is finished by the time the server goes down. Give the new release a copy of your settings and leave the originals where they are.

Hold on to the old archive, the old images, and the old settings, because they are what you keep for a rollback. This advice applies to Kubernetes and Docker Compose deployments alike.